The head of a corporate finance team tells her IT partner two things. On some documents she doesn't want the Claude for Office add-in working at all; on others she is happy for it to run, but without web search.

Both requests fit `access_policies`, the add-in's list of allow/deny statements, configured through the claude-for-msft-365-install plugin. The first uses the `addin.access` action, the kill switch that decides whether the add-in runs at all on the open document, keyed off that document's Microsoft Purview sensitivity label or its path. The second works because every other feature can also be scoped to the open document, where a `deny` turns the feature off while a matching document is open:

```json
{
  "effect": "deny",
  "action": "web_search",
  "resource": {
    "type": "open_file",
    "identifiers": [{ "type": "mip_label_guid", "equals": "<guid>" }]
  }
}
```